**`max_tokens` and incomplete tool use blocks**

The `max_tokens` parameter of the Claude API is a limit that Claude's response can hit before it is finished. When that happens during tool use, the response can contain an incomplete tool use block. The remedy recorded in the evaluation of the Claude Cookbook's Retrieval Augmented Generation (RAG) guide, published July 2, 2024, is to retry the request with a higher `max_tokens` value.